One to three tables belong in a quarterly earnings update, and they summarize rather than reproduce everything comprehensively. To show revisions, the estimates table places old and new numbers alongside a column giving the change. Clear column headers, a shaded header row and a line at the bottom naming where the data came from are required on all of them. The rules are part of best-practices.md in the earnings-analysis skill, shipped with the earnings-reviewer plugin in Anthropic's anthropics/financial-services repository.